To work, `/claude-api managed-agents-secure` depends on two pieces of setup and one input. This subcommand of Claude Code's bundled `claude-api` skill checks a Claude Managed Agents (beta) agent against a security guide. It reads the agent through the `ant` CLI, which must already be set up for the agent's workspace. It also needs a current Claude Code version:

```bash
claude update
```

The input is the agent's ID. Type it after the subcommand, or provide it when the skill asks.